Instructions hidden in a webpage can try to redirect any AI agent that acts in a browser, an attack called prompt injection. Claude Cowork lowers this risk in three ways: a permission request before Claude's first action on a site, blocking of high-risk sites, and a safety check comparing each action with the user's request. Some risk remains, so the advice is to begin on trusted sites, keep watch over tasks with real consequences, and halt a task that seems wrong. These protections are shared by Claude in Chrome and the built-in browser in Claude Desktop.